**Decision guide: choosing a practice setting when you are not at a firm or in-house**

Part 0 of the `cold-start-interview` skill, in the product-legal plugin of Anthropic's anthropics/claude-for-legal repository, closes with a question about practice setting. The options are solo / small firm (no hierarchy), midsize / large firm, in-house, government / legal aid / clinic, and "My practice doesn't fit any of these." The skill has Claude record the setting under `## Who's using this` in the practice profile, which holds the user's configuration. This guide covers the last two options.

**Do you work in government, legal aid or a clinic?** Choose that option. The skill tells Claude to retain the escalation structure, meaning the chain along which issues move upward, while relabeling its roles. The new labels come from the supervision chain of the setting: supervising attorney, director, oversight committee. Claude is also told to ask whether there are restrictions on your practice.

**Does your practice match none of the standard categories?** Say so. The skill's examples of such practices are international arbitration, public international law, amicus-only work, academic consulting, pro bono panel, tribal court, military justice and maritime, along with anything else the standard categories assume away. Claude then invites you to describe the practice in your own words: what you do, for whom, in which jurisdictions and forums, and what the work looks like. It builds the profile from that free-form description and flags which template fields were filled, which were adapted, and which were left empty because they don't apply.

**Should you pick the nearest category anyway?** The skill's reasoning points against it: "A profile built from a forced fit is worse than a sparse profile built from what's actually true."